**Anthropic Human Review blocks attaching a bucket or key**

Anthropic Human Review, while it is still on for a workspace, causes Anthropic to refuse the attachment of a bucket or key to that workspace. Platforms that offer Enterprise Frontier Safeguards (EFS) to their customers resolve this with the Admin API. Send one request that sets both storage fields, so that the bucket is attached and Human Review is turned off together.